**Matching each answer to the right call when many threads ask at once**

Several threads of one workflow run (an execution of a program the agent wrote to run many agents) can ask your client for tool results or confirmations in Claude Managed Agents (beta). All of those events reach you on the session's primary stream, and you can tell the threads apart by `session_thread_id`. Send tool results separately, one to a request, because a single refused event takes the whole request down with it. The link between answer and call is the event's `id`, passed as `tool_use_id` or `custom_tool_use_id`.